Tool inputs, usage, the stop reason and the full content of a streamed Claude response do not have to be reconstructed by the application. A C# developer might be tempted to keep buffers and append each delta (an incremental stream update) until the response is whole, but that hand assembly should be avoided. The Claude API C# SDK performs it and hands back the result as the final `Message`, either through `.Aggregate()` on the stream or through a `MessageContentAggregator` that collects events as they are read.